# Project Plan: An Eval Set Drawn From Production Traffic

**Aim.** Compare claude-sonnet-5-5 with claude-sonnet-5-6 on what customers actually ask. OpenTelemetry traces of Claude requests can be used to build evals from real traffic, and each request can sit within our application's own traces, linked to the user or feature behind it. That link lets us group examples by feature.

**Step 1: confirm the models.** Claude's OpenTelemetry tracing is stable, and both candidates are supported. Should the comparison widen, the complete set is:

- claude-haiku-4-5-20251001, claude-haiku-5-5
- claude-sonnet-4-6, claude-sonnet-5, claude-sonnet-5-5, claude-sonnet-5-6
- claude-opus-4-5-20251101, claude-opus-4-6, claude-opus-4-7, claude-opus-4-8, claude-opus-5, claude-opus-5-5, claude-opus-5-6
- claude-fable-5, claude-fable-5-1, claude-fable-5-2
- claude-mythos-preview, claude-mythos-5, claude-mythos-5-1, claude-mythos-5-2

**Step 2: match each caller to a kind of tracing.** The chat service uses the Anthropic SDK. The search service still reaches Claude through the OpenAI SDK. SDK tracing is limited to clients on the Anthropic SDK, so relying on it would leave search traffic out of the eval set. API tracing covers any client, which makes it necessary for the search service and for any other caller outside the Anthropic SDK. It requires the Admin permission and is supported on the Claude API, where both services run.

**Step 3: set the boundary.** Engineers here also use Claude Code, and one prototype runs on the Agent SDK. Neither is part of this plan. They are handled by separate guides, Claude Code monitoring and Agent SDK observability, and Cowork likewise has Cowork activity monitoring with OpenTelemetry.